**Claude Opus 4.6 lets me pick either thinking mode. For a research agent that chains many lookups, does the choice matter?**

It does if you want interleaved thinking, meaning that Claude reasons about each tool result before its next step. On Claude Opus 4.6 (`claude-opus-4-6`), only adaptive thinking interleaves. Manual extended thinking, the legacy `thinking: {"type": "enabled", "budget_tokens": N}` mode, is available on that model but does not think between tool calls.

Thinking is off by default on Claude Opus 4.6, so request adaptive thinking explicitly in your Claude API call:

```python
thinking={"type": "adaptive"}
```

Interleaving is then automatic. In this mode you steer depth with the `effort` parameter, for example `output_config: {"effort": "medium"}`, instead of a token budget.